**`action`: one parameter that replaces several tools**

`action` is the parameter that lets related operations share one custom tool in Claude Managed Agents (beta). Instead of defining `create_pr`, `review_pr` and `merge_pr` separately, group them into a single tool and let `action` indicate which operation a call wants. Fewer, more capable tools reduce ambiguity about which tool to select, and the overall tool surface becomes easier for Claude to navigate.